Compaction on demand, in beta on the Claude API, is not limited to one use per conversation. After a first compaction, the conversation begins with a compaction block, the returned summary placed first in `messages`. When that conversation grows long once more, the application can compact again, even though it already starts with such a block.